**Q: To see which workspaces a federation rule has, is it just a GET on the same URL used for adding one?**

Yes. In the Claude API's beta organization endpoints, List Federation Rule Workspaces uses the `GET` method on the path that Add Federation Rule Workspace uses with `POST`:

```
GET /v1/organizations/federation_rules/{federation_rule_id}/workspaces
```

The listing call has the same credential requirement as the add call. You must authenticate with an OAuth access token holding the `org:admin` scope, and an Admin API key is not accepted. Such a token comes from the command `ant auth login --scope org:admin` or from a workload identity federation rule.